A backend developer has built a support agent with the Claude Agent SDK. It works, but she cannot tell what it did on a given run or how well it performed, and she would rather not write her own recording code around every call. Datadog addresses this with two out-of-the-box integrations, one for Anthropic and one for the Claude Agent SDK. According to the Claude Marketplace listing for Datadog Agent Observability, these integrations capture traces and performance telemetry automatically. A trace here is the record of the steps in an agent's workflow. Because the capture is automatic and the integrations come ready-made, Datadog says that Claude-powered agents become easier to monitor and to optimize. For her project, the relevant one is the Claude Agent SDK integration, which matches the way her agent was built.